**Q: Want a 1–5 star rating and a summary under 200 characters from Claude. `minimum`, `maximum`, `maxLength` in the schema, done?**

Those three keywords aren't supported. The Claude API's structured outputs, which hold responses and tool inputs to a JSON schema, leave out numerical constraints (`minimum`, `maximum`, `multipleOf`), string constraints (`minLength`, `maxLength`), complex array constraints and recursive schemas.

The rating has a small fixed set of values, so the supported `enum` keyword covers it:

```json
"rating": {"type": "integer", "enum": [1, 2, 3, 4, 5]}
```

The length limit needs a client-side check. If you define the schema as a Pydantic model (Python SDK) or a Zod schema (TypeScript SDK), the SDK strips the unsupported constraint and validates it for you. A raw schema is sent unchanged, so remove those keywords yourself.